**Sending Claude Code requests to a custom API endpoint**

A developer who wants Claude Code's requests to travel through a custom API endpoint might look in the credentials file for a place to enter it. Leave that file alone: Claude Code itself maintains `.credentials.json` when you run `/login` or `/logout`. The endpoint is configured in the environment instead, and the variable to set is `ANTHROPIC_BASE_URL`.